An admin responsible for a data validation Skill may want to look up past edits, have a colleague review a proposed change in a pull request, and restore earlier files after a bad update. All three needs, tracked history, code review and rollback, are met by one practice recommended for enterprise Agent Skills: store every Skill directory (its `SKILL.md` file plus whatever is bundled with it) under source control in Git.